Analysts at a consulting firm keep running out of Claude allowance mid-project and asking for more. A developer wants those asks to show up in the firm's ticketing tool with yes and no buttons for the team lead.

In a Claude Enterprise organization, the Spend Limits API models each ask as a spend limit increase request. Four endpoints list the requests, with the context needed to decide, and resolve them:

```
GET  /v1/organizations/spend_limit_increase_requests
GET  /v1/organizations/spend_limit_increase_requests/{id}
POST /v1/organizations/spend_limit_increase_requests/{id}/approve
POST /v1/organizations/spend_limit_increase_requests/{id}/deny
```

The first call feeds the ticket queue, and the second fills in a single ticket. The yes button posts to the `approve` path and the no button posts to `deny`, each with the request's ID. The integration needs an Enterprise Admin API key with `read:spend_limits` for the two `GET` calls and `write:spend_limits` for the two `POST` calls.